Confirming that a customer-managed encryption key works everywhere on Claude Platform means sending one Messages API request in every workspace that relies on it. Each request needs an API key able to act in the workspace being tested. To know which workspaces those are, fetch the workspace list with the parameter `include_default=true` and keep the entries that carry the key's ID in their `external_key_id` field.